Everything went to the big model, and the app paid routing overhead on top: that is the outcome when a difficulty router for a Claude app is evaluated on hard cases alone. Pricing it fairly takes the whole distribution of requests, and any projected saving stays on paper while the difficulty predictor is untested. The rule is that routers price only on the full traffic frame.